**Q: Bug? I grouped plugin usage by RBAC group, summed the rows, and got more than the organization total.**

That's expected behavior. When you send `group_by[]=rbac_group_id` to the Claude API's beta `GET /v1/organizations/analytics/plugins` endpoint, a user is attributed to every RBAC (role-based access control) group they held at any point during each covered UTC day. Someone who belongs to two groups, or who moved from one group to another partway through a day, counts toward both.

```
GET /v1/organizations/analytics/plugins?date=2026-03-02&group_by[]=rbac_group_id
```

The grouped rows are therefore not an exclusive partition of your members, and their sum can exceed organization-level totals. Take the overall figure from an ungrouped request rather than from adding up group rows.